Take an application that passes Claude a picture together with a written question, handles users in more than one language, calls tools, and expects a text answer. Every item on that list is supported by each current model on Claude Platform. The models in question are Claude Fable 5.2, Claude Opus 5.6, Claude Sonnet 5.6 and Claude Haiku 5.5.